To stay under a size target, a genealogy research helper deletes old reasoning one item at a time until the request is small enough. Sometimes the loop stops halfway through a single assistant turn in which Claude produced two pieces of reasoning back to back, leaving the second without the first.

That stopping point is the flaw. Under preserved thinking on the Claude API, replayed `thinking` blocks are verified before reuse, and dropping them oldest first is allowed. However, thinking blocks that have no other block between them in a turn are checked together. They form one unit: leave out all of them or none. Change the loop so that it groups consecutive thinking blocks within each turn and removes whole groups. A turn ordered thinking, thinking, `tool_use` has one group of two, so the loop either deletes both blocks or keeps both.